Presien's /loop, an agentic intelligence platform that uses Claude to reason over live construction and mining site data, was associated with a large fall in serious safety events. Anthropic's case study on Presien reports that across early deployments, critical safety events dropped by over 70% within the first three months of deployment.